**Q: We're hiring quickly. I assumed that adding people, each with their own AI, wouldn't affect how well the agents perform. Is that so?**

Growth does matter here. According to Claude Academy's course "Building effective human-agent teams," the faster a team grows, the greater the impact that siloed context can have on agent performance. Siloed context is information that stays with one person instead of reaching the team, and it is a risk of single-player AI, where each team member uses AI on their own. A fast-hiring team like yours is therefore more exposed to the problem. The course's alternative is multiplayer AI, in which humans and agents work side by side with shared context.